A team shipping a code-review bot lets its GitHub Actions jobs reach Claude Platform by exchanging the job's identity token, with no interactive login. That setup was configured piece by piece, and the release engineer now wants a script to audit and maintain it.

The setup is workload identity federation (WIF), and the Admin API manages two resources for it. Federation issuers live at `/v1/organizations/federation_issuers`, reached in the Python SDK through `client.beta.organization.federation.issuers`. Federation rules live at `/v1/organizations/federation_rules`, reached through `client.beta.organization.federation.rules`. Each accessor has `create`, `list` and `archive`, in SDK releases from August 26, 2026 on.

The `ant` CLI commands are `ant beta:organization:federation:issuers create|list|archive` and `ant beta:organization:federation:rules create|list|archive`. An audit starts with:

```bash
ant beta:organization:federation:issuers list
ant beta:organization:federation:rules list
```

Both resources reject API keys and require an `org:admin` OAuth bearer token, supplied in `ANTHROPIC_AUTH_TOKEN`.